A data analyst is designing an experiment to compare two language models inside a document tool. His manager asks what outcome another company tracked and how far the number moved.

Gamma, an AI-powered presentation platform, looked at user feedback. As Anthropic's customer story reports, Gamma ran an A/B test, a comparison of two versions, of Claude 3 Haiku against its existing solution, and positive feedback for advanced use cases increased 30%. Advanced use cases were the weak spot. Gamma's initial models had handled simple tasks such as one-line prompts in English but struggled with harder ones such as turning a long document into a presentation, where feedback had been about 50% positive and 50% negative. When the analyst quotes the 30% increase, he should attach it to advanced use cases and to Claude 3 Haiku.